**The role that only one account can hold**

One built-in role in a Claude Team or Enterprise organization is limited to a single holder. An organization that prefers not to attach that role to any specific employee may give it to a service account with no link to an individual user. Anyone counting licenses should include this seat, because it consumes one license from the plan. The role with these properties is the Primary Owner.